**How the `/pre-meeting` skill builds its agenda and talking points**

These steps describe what the `/pre-meeting` skill, part of Anthropic's Claude for Financial Advisors plugin, instructs Claude to do when preparing an advisor for a client review.

1. **Draft the agenda.** It should fill 30-45 minutes, with a time box on each item.
2. **Write 3-5 talking points in plain English.** They concern the portfolio or the markets. Personal talking points belong in Relationship Signals. Add likely client questions with suggested framing.
3. **Open with underperformance if there is any.** A portfolio that trailed its benchmark is addressed first, with an honest explanation, just as it leads the Portfolio Review tables. The skill's reasoning is that advisors who dodge it lose trust.
4. **Word platform flags as discussions.** A fund health flag, risk flag or fund idea is something to discuss, never a move on the holding such as review, swap, trim or sell. Mark it † in the agenda, talking points or action items, and add this line beneath:

   *† flagged by [platform] for discussion; not a recommendation*
5. **Draw outside content only from a connected, vetted provider,** for example Capital Group or BlackRock, and cite what it returned in this run. Claude's own web searches and its memory of articles or studies are excluded, because unverified content that sways a client's decision is a liability.
6. **Handle the no-provider case.** A market topic becomes a plain-English discussion point with no outside citation. Should the advisor ask for articles, Claude searches as asked and says plainly in chat that no vetted research provider is connected, so the results are from the web and not vetted.